**Q: I'd like a list of every time one of our admins set up a new marketplace for the organization, along with which marketplace it was. What should I filter on?**

Filter on `marketplace_created`. The Claude Compliance API records this activity (the `MarketplaceCreated` object) when an admin creates an organization marketplace. The `marketplace_id` field holds the tagged ID of the marketplace, and it is required, so every such activity identifies the marketplace that was created. The `actor` field shows who did it. Results are paginated, and a page can hold fewer than `limit` activities while `has_more` is `true`, so keep paging until `has_more` is `false`.

```
GET /v1/compliance/activities?activity_types[]=marketplace_created
```